**Q: Helm rollout finished on our Claude Enterprise MCP tunnel. How can I prove the pods read the new connect token Secret before moving on?**

Print the Secret that each gateway pod's `TUNNEL_TOKEN` variable refers to:

```bash
kubectl -n mcp-tunnel get pods -l app.kubernetes.io/instance=mcp-tunnel,app.kubernetes.io/component=gateway \
  -o jsonpath='{..env[?(@.name=="TUNNEL_TOKEN")].valueFrom.secretKeyRef.name}'
```

Go on with the replacement only when the output contains the new Secret's name and no other name. If the old name still appears, a pod reads the old token, and an install disconnects when its token is revoked. This check belongs to the Helm procedure in which you created a new Secret for the token yourself. For an install with another name, use that name in place of `mcp-tunnel` throughout the command.